**Q: Where is the switch that lets API keys remove members via the Claude Admin API?**

It's on the Security page of the Claude Console, at https://platform.claude.com/settings/security. An admin turns on the setting named **Allow API keys to perform sensitive actions**.

"Sensitive actions" are the Admin API requests that can change who has access, weaken your organization's protections, or move its data. Removing a member with `DELETE https://api.anthropic.com/v1/organizations/users/{user_id}` is one of them. Without the setting, every type of API key is refused for these requests and you need an access token with the `org:admin` scope. Turn the setting on only for a tool that can't send a token or an automated job that must manage admins, and switch it off when nothing needs it.